Supplying eval cases and on-hand inputs to a Claude Managed Agent, and fetching its outputs afterwards, requires uploading files, listing them with `?scope_id=` and downloading them. The launch-your-agent skill does all three through `/v1/files`, the Files API. Letting the agent learn is a separate job with its own setup: the skill calls `POST /v1/memory_stores` and then lists the result in the session's `resources[]`, which gives the agent a memory store.